**Q: For an initiating-coverage report, I was planning to collect all my charts into an exhibits section at the end. That's what the template wants, isn't it?**

No, it asks for the opposite. The report template of the initiating-coverage skill, in Anthropic's anthropics/financial-services repository, states as a critical principle: "Charts should be embedded within text sections, NOT grouped on separate pages." Every page except the table of contents should carry at least one chart or table.

The target is 20-30+ charts spread throughout the report. A competitive positioning matrix, for example, belongs alongside the investment thesis text that discusses it, not in a block of exhibits at the back.